**Decision guide: which OAuth scope to request for Linked billing**

Linked billing, in beta on the Claude API, connects a customer's Claude organization to your app so that your back end can bill requests to it. The scope is set in the pushed authorization request, the call your back end makes to `auth.claude.com` before sending the customer to approve. There are two choices.

**`billing:attribution` alone.** This is the Linked billing scope. Request it when your back end doesn't need a refresh token.

**`billing:attribution offline_access`.** Ask for this to receive a refresh token too. It requires the **Offline access** setting to be turned on for your app. Whether a refresh token is needed depends on how your back end bills.

Settle the question early if you can. When `offline_access` is added for a customer who has already linked, the result is a new connection, and it replaces the earlier one.

The scope is only one of the fields that shape the request. Under either choice, these two stay the same, because they are what marks the call as Linked billing:

```json
{
  "scope": "billing:attribution offline_access",
  "connection_type": "organization_shared",
  "connection_auth_target": "platform"
}
```

That fragment sits in a larger body, which also carries `response_type` set to `"code"`, `client_id`, the registered `redirect_uri`, `user_profile_id`, `state`, `code_challenge`, `code_challenge_method` set to `"S256"`, `client_assertion`, and `client_assertion_type` set to `"urn:ietf:params:oauth:client-assertion-type:jwt-bearer"`.